**`httpx2`: package provenance**

`httpx2` is the maintained fork of `httpx`, by the original author of `httpx`. Pydantic publishes it, its repository is `github.com/pydantic/httpx2`, and its version line is 2.x. The `anthropic` Python SDK 1.x depends on it for HTTP. Because the name closely resembles `httpx`, code reviewers and supply-chain scanners may flag it as a possible typosquat, meaning a package named to imitate a well-known one. It is legitimate. With 1.x installed, this command imports both packages and prints the SDK version:

```bash
python -c "import anthropic, httpx2; print(anthropic.__version__)"
```